**Q: How do I get self-hosted Claude Managed Agents? I'd like to run the server ourselves and don't know where to start.**

Contact your Anthropic account team, because that is how access to self-hosted Claude Managed Agents is requested. It's worth asking colleagues first whether a Claude Console organization that you belong to has already been granted access. If one has, sign in to the Claude Console at https://platform.claude.com and switch to that organization. If none has, send the request to the account team that works with your company.